**How Claude Desktop on 3P learns which models a gateway offers**

There are two ways for Claude Desktop on third-party (3P) to know the models behind a self-hosted LLM gateway. Either the administrator writes out the model list, or the app discovers the models on its own. Automatic discovery depends on the gateway answering one particular request. If that support is missing, a manually supplied list is needed. The endpoint that enables discovery is `GET /v1/models`, and gateways are not required to implement it.